Updating your own skill from Chat is irreversible, so read the new file before confirming. In Claude Desktop for Claude for Government, explain the change and make four requests of Claude: read the existing `SKILL.md` (the skill's instructions), put the entire updated skill in a new file called `SKILL.md`, leave the skill's name the same, and display the file. On Windows this route requires version 4.16336.0 or later. After reviewing the file, pick **Update** or **Save plugin** on it (**Save skill** before 19.39161.0) and confirm.